**Workspace retention settings do not show in organization settings**

If a retention setting has been applied to one individual workspace, the Claude Compliance API's effective organization settings will not reflect it. The settings that report compliance arrangements with Anthropic answer a narrower question: whether each arrangement holds for the organization as a whole. This organization-level scope applies to every compliance-arrangement setting in the `SettingRetrieveResponse` object from the "Get effective organization settings" endpoint.